**When my Claude Managed Agents agent calls a tool I defined myself, how do I find out, and do I just run it every time?**

The session's event stream emits an `agent.custom_tool_use` event. Its `name` field identifies the custom tool and its `input` field carries the arguments. In the Python SDK, inside a loop over `client.beta.sessions.events.stream(session_id=session.id)`:

```python
import json

if event.type == "agent.custom_tool_use":
    print(f"\nCustom tool call: {event.name}")
    print(f"Input: {json.dumps(event.input)}")
```

Don't execute the tool merely because the event appeared. The event also has an `evaluated_permission` field, and that value decides whether your client runs the call. When it is `"allow"`, you run the tool and send back a `user.custom_tool_result` event whose `custom_tool_use_id` is `event.id`.